# Self-check quiz: true or false for Inference hooks server developers

Each statement concerns the AI security server that answers Inference hooks requests (Claude Enterprise organizations only). A *file frame* describes an upload under file checks, which are in beta. A *tool call frame* lists tool calls that Claude produced.

**1. A successful Test connection shows that uploads are handled properly.**
False. **Test connection** sends no file frame.

**2. Code must guard against `sensitivity_labels` or `content` being missing from `file`.**
False. Both objects are always present. The first reports what Anthropic found when looking for labels, and the second holds the file or why it isn't sent. They sit beside `file_name` (string), `media_type` (string) and `size_bytes` (integer or null).

**3. `media_type` always comes from inspecting the file.**
False. The bytes are used where possible, then the caller's claim, and finally `application/octet-stream`. Likewise, `size_bytes` may be caller-reported, or `null` when unknown at send time.

**4. A rule matching names that end in `-final.docx` can miss files.**
True. Long names can be cut, usually preserving only the extension at the end, and the upload route may have replaced the caller's name.

**5. A file frame's `session_id` confirms that the member owns the conversation.**
False. It is merely what the app sent (`null` with no session), so no rule should depend on it.

**6. A prompt frame and its tool call frame share `session_id` but not `request_id`.**
True, where `session_id` is set. The tool call frame's own `request_id` is opaque.

**7. Every tool call and its result appear in tool call frames.**
False. Some calls might be left out, and a response containing only those yields no frame. Results never ride in this frame. They show up in a later prompt frame when sent back to Claude, and some are replaced by a placeholder or omitted.